# Pre-launch checklist: tools and effort for a Claude API agent

Work through this list before releasing an agent that uses a bash tool, meaning a tool through which Claude issues shell commands. The harness is your code that handles Claude's tool calls, and it sees each bash call only as a command string. The first four items match the four reasons to give an action a dedicated tool with typed arguments.

- [ ] **Security boundary.** List the actions that are hard to reverse, such as external API calls, outgoing messages and data deletion. Decide which should wait for user confirmation, and expose those as dedicated tools that the harness can gate.
- [ ] **Staleness checks.** Consider whether a file might change between Claude's read and Claude's write. If so, route writes through a dedicated `edit` tool that refuses a write when the file has changed since Claude last read it. Bash can't enforce that rule.
- [ ] **Rendering.** Note any action that would benefit from custom UI, and give it a tool that the harness can recognize and display.
- [ ] **Scheduling.** Check how read-only searches are issued. Inside bash, a parallel-safe `grep` can't be told apart from a parallel-unsafe `git push`, so the harness must run calls one at a time. Dedicated `glob` and `grep` tools can be marked parallel-safe.
- [ ] **Effort.** Weigh the cost of a wrong result against token cost. The effort parameter trades thoroughness against token efficiency, and where correctness matters more than cost the request should carry:

```
output_config: {effort: "max"}
```